A travel booking company has services in several languages, and each manages Claude's uploaded instruction folders through the SDK's beta namespace. Renaming every call site is a lot of work, so the lead developer asks whether upgrading dependencies is enough to stop sending the old header.

For Agent Skills, it is, from these releases onward:

| SDK | First release |
| --- | --- |
| Python | 1.2.0 |
| TypeScript | 0.122.0 |
| Go | 1.68.0 |
| Java | 2.59.0 |
| PHP | 0.45.0 |
| Ruby | 1.67.0 |
| C# | 12.44.0 |

On them, `client.beta.skills` (C#, Go: `client.Beta.Skills`; Java: `client.beta().skills()`; PHP: `$client->beta->skills`) omits the `skills-2025-10-02` header and returns the same shapes as `client.skills`. The upgrade therefore changes responses as well: code that reads `display_title` or `latest_version` must switch to `display_name` and `latest_version_id`.